**Q: Could someone paste a curl example for rotating an MCP tunnel token on the older Admin API? We haven't migrated yet.**

Here is the call to the deprecated Rotate Tunnel Token endpoint:

```bash
curl https://api.anthropic.com/v1/organizations/tunnels/$TUNNEL_ID/rotate_token \
    -X POST \
    -H 'anthropic-version: 2026-10-21' \
    -H 'anthropic-beta: mcp-tunnels-2026-05-19' \
    -H "Authorization: Bearer $ANTHROPIC_API_KEY"
```

Set `TUNNEL_ID` to the tunnel's ID and `ANTHROPIC_API_KEY` to your credential. The beta header is the `mcp-tunnels-2026-05-19` version, which existing integrations use together with the `org:manage_tunnels` scope. No body is needed, because `reason` is optional. This works only during the migration window; afterward the endpoint will be removed, and `/v1/tunnels` on the Claude API is its successor.